To learn how many pages a PDF has and collect all of its text in one string, open the document, take the length of its page list, and concatenate each page's extracted text. The quick start of the research-agent `pdf` skill (anthropics/claude-agent-sdk-demos) does this with the `PdfReader` class from pypdf.

```python
from pypdf import PdfReader, PdfWriter

reader = PdfReader("document.pdf")
print(f"Pages: {len(reader.pages)}")

text = ""
for page in reader.pages:
    text += page.extract_text()
```